Where Claude's proposed file changes appear in Claude Code, either the terminal or the VS Code or JetBrains diff viewer, is decided by `diffTool`. Landing in agent view rather than a new conversation after running `claude` without arguments comes from `defaultToAgentsView`. Having Chrome integration on at session start, in the interactive CLI and the VS Code extension, comes from `claudeInChromeDefaultEnabled`. All three belong in the global config file `~/.claude.json`, which is distinct from the user settings file `~/.claude/settings.json`.